Incremental completions were part of the new streaming format that Claude API version `2023-06-01` brought to server-sent events (SSE). Each piece holds only the new text:

```
" Hello", " my", " name", " is", " Claude."
```

The earlier format was cumulative, repeating what had already been sent:

```
" Hello", " Hello my", " Hello my name", " Hello my name is", " Hello my name is Claude."
```